Anthropic's Code Modernization Playbook says many retailers continue to operate inventory systems developed decades ago. When point-of-sale systems update inventory only through nightly batch processes, the playbook explains, buy-online-pickup-in-store becomes problematic, and so does real-time inventory visibility. It also says that Amazon and other digital-native retailers have shaped what customers expect in terms of real-time visibility and channel integration.